**Finding out what personal data Anthropic holds about you**

Someone with a Claude account who wants to see the personal information Anthropic keeps on it will not find a procedure in the Claude Help Center article on that question. That entry, dated March 16, 2026 and listed among the Security and compliance articles for Team and Enterprise plans, answers with a single referral. For details on gaining access to this information, it sends the user to Anthropic's Privacy Center.